**To save tokens, our chat app trims old turns out of the conversation before each Claude API call. Safe to keep doing that on Claude Fable 5.2?**

Treat it as unsafe until you've tested it. Claude Fable 5.2 requests go through a prefix check, which tests whether anything ahead of a thinking block (the `system` prompt, the `tools`, or any earlier message) has changed since the model produced that block. A request that fails gets a 400 error saying `The block is bound to a different conversation`.

Removing earlier messages is a history edit, as is changing or reordering them. Since your code builds `messages` itself, run the prefix check test in the Claude Fable 5.2 migration guide. Nothing changes for requests built by Claude Code, claude.ai, Claude Managed Agents or the Claude Agent SDK.